**Q: Doesn't the MCP C# SDK already check the `Origin` header for me? I figured that came built in.**

It doesn't, although the MCP transport specification requires servers to validate `Origin`. Add middleware, as the MCP authorization guide's ASP.NET Core example does. Rejecting browser requests from other origins protects against DNS rebinding:

```csharp
string[] allowedOrigins = [serverOrigin];
builder.Configuration["AllowedHosts"] = "localhost;127.0.0.1;[::1]";

var app = builder.Build();

app.Use(async (context, next) =>
{
    var origin = context.Request.Headers.Origin.ToString();
    if (origin.Length > 0 && context.Request.Path.StartsWithSegments(mcpPath)
        && !allowedOrigins.Contains(origin))
    {
        context.Response.StatusCode = StatusCodes.Status403Forbidden;
        return;
    }
    await next();
});
```

For `http://localhost:3000/mcp`, `serverOrigin` is `http://localhost:3000` and `mcpPath` is `/mcp`. A request to that path with a non-empty, unlisted `Origin` gets `403`. `AllowedHosts` lists the host names the server doesn't reject.